BlueFlame AI's platform, which is powered by Claude, offers investment teams five capabilities listed in Anthropic's case study. It provides automated processing of deal room documents, simultaneous comparison of hundreds of companies, portfolio-wide extraction and analysis of KPIs (key performance indicators), generation of tailored investment insights, and comprehensive due diligence automation.